# Questions and answers: extending a Claude Code custom theme

The questions below start from this Claude Code CLI theme, saved as `~/.claude/themes/midnight.json`. Its `overrides` object assigns colors to named tokens on top of the `dark` preset.

```json
{
  "name": "Midnight",
  "base": "dark",
  "overrides": {
    "claude": "#a78bfa",
    "planMode": "#38bdf8",
    "diffAdded": "#14532d",
    "diffRemoved": "#7f1d1d",
    "userMessageBackground": "#1e1b4b"
  }
}
```

**Must a theme stick to one group of tokens?**
No. Midnight draws on several groups in one file, changing the brand accent, the plan mode border, both diff backgrounds, and the background behind your messages.

**Midnight styles plan mode. What about the other modes and indicators?**
`planMode` handles the plan mode accent and plan messages. Add `autoAccept` for the accept-edits mode accent, `fastMode` for the fast mode indicator, and `ide` for the IDE connection indicator. `effortUltra` colors the `ultracode` tag, which appears on the input box border while ultracode is on.

**Which token changes the highlighted row in a picker?**
That is `suggestion`, and the same value applies to autocomplete suggestions.

**Can permission prompts have a border color of their own?**
Yes. Permission prompt borders follow the `permission` token.

**Where do the `CLAUDE.md` indicators get their color?**
They get it from `remember`, which covers both memory and `CLAUDE.md` indicators.

**What happens to tokens that Midnight doesn't list?**
They fall through to the base preset. Until you add `suggestion`, `permission`, or `remember` to `overrides`, those elements keep their `dark` colors.